**Q: How are permissions handled on Claude Platform on AWS? I've been asked to say exactly what access our app needs.**

Permissions come from AWS IAM. On Claude Platform on AWS, each API capability requires specific IAM actions, and you grant those through IAM policies. A policy uses action names to say what is allowed and resource ARNs, the identifiers of AWS resources, to say what it applies to.

To answer the request, list the API capabilities your app calls and look up the IAM actions that each one requires. Anthropic documents the action names and resource ARNs along with policy examples. If the app later starts using another capability, check which actions that capability requires.